**"Claude doesn't have permission to use virtualization (/dev/kvm)" on Linux**

"Claude doesn't have permission to use virtualization (/dev/kvm)" is a message from Cowork, the feature for longer agentic work in the Claude desktop app on Linux (beta). It means your user can't access `/dev/kvm`, which Cowork needs for its virtual machine. Add your user to the `kvm` group:

```bash
sudo usermod -aG kvm $USER
```

Then log out and back in. Joining the group matters even where `/dev/kvm` already works for you, because Cowork also needs `/dev/vhost-vsock`, which only members of the `kvm` group can open.